**Why `except OSError` around the token write?**

*Our secret store client has its own exception class. Does the Linked billing Python refresh sample still work as written?*

Swap your class in, since `OSError` is only a stand-in. This loop in Anthropic's sample for Claude Platform OAuth (beta) runs after a refresh succeeds. If storing the new tokens fails, it repeats the write up to 5 tries and never refreshes again:

```python
for attempt in range(5):
    try:
        save_tokens(connection_id, tokens)
        return tokens.access_token, tokens.expires_at
    except OSError:  # your secret store's error type
        if attempt < 4:
            time.sleep(2**attempt)
error = hold_error(
    connection_id,
    "The refresh succeeded, but the new tokens could not be saved.",
)
error.new_tokens = tokens
raise error
```

The pauses are 1, 2, 4 and 8 seconds. When all five writes fail, you get a `RefreshOnHoldError` whose `new_tokens` holds the tokens that you must store yourself.